**Q: My `claude remote-control` server warns that it "could not renew this computer's connection" and says to run `claude /login`. The server occupies that terminal, so where do I type it? Would my other laptop do?**

Use the machine that runs the server, in a second terminal. When Claude Code's `Remote Control could not renew this computer's connection` warning tells you to run `claude /login`, open another terminal on that same machine and run:

```text
claude /login
```

Then sign in with your claude.ai account. The server renews its connection's credential with that claude.ai login, and it stops if it still can't sign in after the current credential has expired.